**SEP-2596 and the wire-level deprecation signal**

SEP-2596, a Process SEP for the Model Context Protocol created on 2026-04-17, does not define a wire-level deprecation signal, meaning a warning carried in protocol messages themselves. As an example of what one could look like, it mentions a `_meta` deprecation field on responses, comparable to the Kubernetes `Warning` header. Such a signal would reach implementers who use no official SDK and skip the changelog, but SEP-2596 classifies it as a Standards Track change outside its own scope.